**Reading the question and Claude's answer inside a trace**

To debug an odd answer from Claude in your observability platform, you may want the prompt and the reply attached to the request's OpenTelemetry span. The Anthropic SDK doesn't record either one unless you opt in. There are two ways to opt in. One is an environment variable:

```bash
ANTHROPIC_OPEN_TELEMETRY_TRACES_CONTENT_MODE=content
```

The other is to give the client option `traces.content_mode` the value `content`. With neither in place, the SDK stays on its default content mode, which is called `metadata_only`.